`server.json` is the standardized format the MCP Registry uses to describe a Model Context Protocol (MCP) server. It covers four aspects of a server: its identity, its packages, its runtime configuration, and its capabilities. The MCP Registry Working Group owns the schema and coordinates changes with the Server Card Working Group, so that the Server Card format stays a coherent subset of `server.json`.